After a kitchen-appliance maker launched in six new countries, its help queue grew faster than anyone could read it. Warranty claims, spare-part orders and installation questions all arrive in one pile, and a dropdown that customers fill in themselves is often wrong.

This job has a name, ticket routing: deciding what kind of request each support ticket is and sending it to the right place. Anthropic publishes a ticket routing guide among its in-depth production guides to common Claude use cases. It gives best practices for using Claude to classify customer support tickets and route them at scale, which is the volume problem the appliance maker now has. The team should start there. If it also wants a chatbot for customer support interactions, a separate customer support agent guide covers that use case.